**Claude API PDF citations and images**

PDF citations in the Claude API point only to text. When a PDF is sent as a document block with `"citations": {"enabled": True}`, the images in the file are processed, but at this time only its text content can be cited. The citations that come back have the type `page_location`, and each quotes one or more sentences of the PDF's text in `cited_text` along with page numbers.